A teammate asks Chidi what is stored in the sign-in named `other-ws`, which he set up months ago for a hiking-trail guide app. His usual trick is to switch the `ant` CLI over to that sign-in, poke around, and hope he remembers to switch back.

Each saved sign-in is a profile, and reading one is the job of `ant profile get`. The `--profile` flag names the profile to inspect:

```bash
ant profile get --profile other-ws
```

This looks at the profile without editing it; changes go through `ant profile set` instead. A related but different question is which credential his commands are using right now, and `ant auth status` answers that one. An `ANTHROPIC_API_KEY` or `ANTHROPIC_AUTH_TOKEN` in the environment takes precedence over the active profile, so the profile he reads is not necessarily the credential in use.